When 20 to 30 percent of would-be support tickets are solved by customers using self-service options, and so never enter the routing system, a support operation is meeting the usual target. The strongest performers reach 40 percent or more. Since higher numbers point to effective triage ahead of routing, teams evaluating ticket routing with Claude, or another system, track this share as the self-service deflection rate.